**Limiting how deep a memory listing goes**

*Our Managed Agents memory store has grown into a heavily nested set of paths. We're building a browser for it in Python and would rather not walk the entire tree on each request. Is there a control for that?*

Yes: `depth`. On `client.beta.memory_stores.memories.list` in the Python SDK, the `depth` parameter bounds how far the tree walk goes when listing the memories in a store. It does a different job from `path_prefix`, which scopes the listing to a part of the store such as `"/notes/"`. Your browser should also handle `MemoryPrefix` entries (`type: "memory_prefix"`), the directory-like nodes holding only a `path` that appear in hierarchical listings. Memory stores in Claude Managed Agents are in public beta under the `agent-memory-2026-07-22` header.